**Why a VS Code dictation message mentions 15 seconds or 2 minutes**

A voice recording in the Claude Code VS Code extension can end on its own, and the wording of the notice depends on the version. Current releases say 60 seconds for the case where no speech is recognized and 10 minutes for the time limit: `Dictation stopped: no speech recognized for 60 seconds` and `Dictation stopped at its 10-minute limit`. Seeing the shorter figures in those two notices points to a release earlier than v2.1.332, where the texts were `Dictation stopped: no speech recognized for 15 seconds` and `Dictation stopped at its 2-minute limit`.